**Information architecture in a drafted Agent Skill**

Information architecture refers to how the content of an Agent Skill is organized, for example what stays in `SKILL.md` and what moves to a separate file. To improve it, the developer asks Claude A, the Claude instance helping to author the Skill, to arrange the content more effectively. A sample prompt:

```text
Organize this so the table schema is in a separate reference file. We might add more tables later.
```